How do you report a bad tool call that has no ID? The author of a birdwatching field journal hit this when a streamed request to Claude Opus 5.6 threw an exception midway through a save, leaving nothing to attach an error message to.

Her tool uses `eager_input_streaming`, so the Claude API forwards tool JSON unvalidated. When that JSON cannot be parsed at all, the Python SDK raises `ValueError` while the stream is being iterated, before the `tool_use` block completes. A `tool_result` must reference a `tool_use_id`, and none exists, so an error result is impossible. The loop re-sends the identical request, leaving `messages` untouched:

```python
except ValueError:
    json_retries += 1
    if json_retries > 2:
        raise
    continue
```

The matching `try` wraps the whole `with client.messages.stream(...)` block inside `while True:`. The fixed cap keeps the retries from running forever.